`afplay` and `osascript` are the two programs called by the example Claude Code Notification hooks in the hooks-patterns reference of the claude-automation-recommender skill (claude-code-setup plugin). The `permission_prompt` matcher, which fires when Claude requests permissions, runs:

```
afplay /System/Library/Sounds/Ping.aiff
```

The `idle_prompt` matcher, which fires when Claude is waiting for input (60+ seconds idle), runs:

```
osascript -e 'display notification "Claude is waiting" with title "Claude Code"'
```